**Q: I've got the path for archiving a Managed Agents session on Amazon Bedrock, but I figured it goes to one global Anthropic hostname. Is that right?**

No, the request goes to a regional AWS host. For Managed Agents on Amazon Bedrock, the beta Archive Session call is sent to `https://bedrock.$AWS_REGION.amazonaws.com`, where `$AWS_REGION` stands for your AWS Region. Joining that host to the endpoint path gives the full URL:

```
https://bedrock.$AWS_REGION.amazonaws.com/anthropic/v1/sessions/$SESSION_ID/archive
```

Two values need filling in: the Region in the hostname and the session's ID in place of `$SESSION_ID`. The call uses the POST method. In the reference curl example, the same `$AWS_REGION` variable shows up a second time in the signing option, `--aws-sigv4 "aws:amz:$AWS_REGION:bedrock"`.